A market-research tool built on Claude Managed Agents has a main agent that calls tools and hands tasks to subagents. Its developer turned on incremental output for the session stream and expected tool calls and subagent drafts to unfold on screen too, but only the main agent's prose does.

Live previews, requested per connection with `event_deltas[]`, cover assistant text on the one thread that the connection is reading. Tool use, tool results, MCP results and activity on any other thread are never previewed on that connection. Previews on the session-level stream, `GET /v1/sessions/{id}/events/stream`, stay scoped to the primary thread.

To watch a subagent write, open its thread stream at `GET /v1/sessions/{sid}/threads/{tid}/stream` with `event_deltas[]` set to `agent.message`, and run one accumulator instance per connection. Tool activity has no preview on that stream either.